**Why Claude Code may decline to write to `.mcp.json`**

A `.mcp.json` file whose MCP servers sit at the top level, without an `mcpServers` key around them, could previously be overwritten when a project-scoped server was added. As of the November 17, 2026 release, Claude Code 2.1.327, the operation halted in that case and left the file as it was. The command affected is `claude mcp add --scope project`.